A platform engineer keeps his team's shared skills in a separate folder outside the main project. He wants them picked up when he adds that folder to a session, and he has noticed that with many skills, some descriptions get cut off.

Claude Code 2.1.32 made two relevant changes. The `--add-dir` flag adds additional directories to a session, and from 2.1.32 any skills defined in `.claude/skills/` within those directories are loaded automatically. He places the skills under `.claude/skills/` in the shared folder and passes that folder with `--add-dir`.

The second change concerns the skill character budget, the room allowed for skill descriptions. In 2.1.32 it began to scale with the context window, at 2% of context. Users with larger context windows can therefore see more skill descriptions without truncation.